The `amazon-ads` skill in the Supermetrics Ads & Marketing Analytics plugin, listed in the Claude marketplace, provides Amazon Ads reporting through Supermetrics. It covers Sponsored Products, Sponsored Brands and Sponsored Display, reporting spend, sales, ACoS (advertising cost of sales) and ROAS (return on ad spend). Results can be broken down by campaign, keyword, search term and ASIN, Amazon's product identifier. The skill also reports Seller Central sales.